To retrieve a single transaction from TRES Finance by the hash a user provides, the `tres-tx-story` skill for Claude Code calls the GraphQL `transaction` field with three arguments: the hash as `identifier`, a currency, and `limit: 1`.

```graphql
transaction(identifier: $hash, currency: $currency, limit: 1)
```

The values come from this variables object, in which the currency is `"usd"`:

```json
{ "hash": "<user_provided_hash>", "currency": "usd" }
```

The operation wrapping that call, used in the skill's second step, is declared as `GetTransactionByHash($hash: String!, $currency: String)`.